A contractor who built a nightly log export for an online bookstore has left. The remaining developer holds two assumptions: that the contractor's credential will lapse eventually, and that removing it leaves a few hours for tonight's run to finish.

Neither holds for the Compliance API. A Compliance Access Key (`sk-ant-api01-...`, created in claude.ai) has no automatic expiry, so it keeps working until someone deletes it. Deletion, for both Compliance Access Keys and Console Admin API keys (`sk-ant-admin01-...`), applies to the very next request. No grace period exists, and an export still using the deleted key stops working at its next call.

To retire the contractor's key safely, the developer first moves the export to a replacement with the same scopes and confirms that it succeeds. The old Compliance Access Key is then deleted in the **Keys** section of claude.ai's API settings page.